The continuous feedback loop in fine-tuning Claude for legal summaries keeps the process going past the first training run. Fine-tuning, the retraining of the model on a curated dataset (currently only through Amazon Bedrock), is not a one-time process. While Claude goes on generating summaries, you add new examples where it underperformed, and those examples refine its capabilities further. Over time the loop yields a model highly specialized for your legal summarization tasks.